Chunk is CircleCI's autonomous AI agent, built with Claude, and its job is to identify and resolve maintenance issues related to CI/CD (continuous integration and continuous delivery) with minimal human intervention. CircleCI is a medium-sized software company based in North America. Its CI/CD platform processes billions of jobs annually for teams at Okta, Hinge and Hugging Face.